**Q: CoSens plugin for Claude: which host does its connector talk to?**

It connects to rsi.cosens.ai. The plugin's listing in the Claude marketplace shows one connector, named Cosens, with that address. Note the spelling: the plugin is written CoSens, while the connector's name appears as Cosens. The connector ships alongside the plugin's four skills, which are document, recall, remember and workflow, and its five hooks. The listing describes the plugin as a whole as "CoSens Memory and RSI", for recalling and saving durable context, uploading documents, and reusing Recipes learned from completed work.